A solar installer's quoting tool has a backup credential that sits switched off. One request to turn it back on was refused, so the developer tried a different URL that updates the key's status, hoping to get around the block. It was refused too.

The Admin API offers two ways to enable an API key in a Claude Console organization, and it treats them identically:

```
POST /v1/organizations/api_keys/{api_key_id}/enable
```

```
POST /v1/organizations/api_keys/{api_key_id}
{"status": "active"}
```

Both forms are sensitive actions, since enabling a key changes who has access. By default a sensitive action must be sent with an access token that has the `org:admin` scope; an API key gets a 403 with `api_key_sensitive_actions_disabled`. Changing URLs makes no difference. The developer picks either form and sends it with the token, which is short-lived and therefore less harmful if leaked.